**"No" in the ZDR column: where the data ends up**

"No" for ZDR marks a Claude API feature as ineligible for zero data retention. It has two consequences for organizations on legacy zero data retention (Legacy ZDR) or on Enterprise Frontier Safeguards ZDR (EFS ZDR, in beta). First, the API can't be relied on to block the feature. Second, whatever data the feature handles falls outside the arrangement and follows the retention policy documented for that feature. Agent Skills is an example, with skill data retained according to standard policy. Both consequences apply unless the table's Details column says otherwise.